**Q: Columns for the savings table in a Claude API cost report?**

The ranked shortlist in a `/claude-api cost-optimize` report requires four columns:

```
Lever | Type (free win / tradeoff) | Savings ceiling | Data source (measured / usage logs / code estimate)
```

A lever is one cost-reduction technique. Its type is "free win" when it lowers cost without lowering output quality, as prompt caching does, and "tradeoff" when it exchanges cost for intelligence, as lowering effort does. The data source column tells readers whether the number was measured, taken from usage logs, or estimated from code. State each savings ceiling in the unit tier that your available data supports. The table also takes the caption "ranked by savings ceiling, not application order."